"[Response truncated due to max_tokens limit]" and "[Response truncated due to context window limit]" are two notes that tell a reader why Claude's text ends early. Python code chooses between them from `response.stop_reason` on the Claude Messages API response: the first matches `max_tokens` and the second matches `model_context_window_exceeded`. Text from any other stop reason passes through unchanged. This sample is not for requests that enable Resumable Messages (beta), which have their own steps.

```python
def handle_truncated_response(response):
    text = next((block.text for block in response.content if block.type == "text"), "")
    if response.stop_reason in ["max_tokens", "model_context_window_exceeded"]:
        if response.stop_reason == "max_tokens":
            note = "[Response truncated due to max_tokens limit]"
        else:
            note = "[Response truncated due to context window limit]"
        return f"{text}\n\n{note}"
    return text
```